**Measuring PDFs up front, with the endpoint's HIPAA status**

Supplier catalogs arrive at a furniture retailer as PDFs, and some are far bigger than their file names suggest. The developer wants each catalog's size before asking Claude Opus 5.6 to extract product details on the Claude API, and is writing a short description of the step for teammates.

Token counting at `/v1/messages/count_tokens` handles PDFs sent as base64; `url` and `file` document sources return an `invalid_request_error`. In the Python SDK:

```python
import base64
import anthropic

client = anthropic.Anthropic()

with open("/path/to/catalog.pdf", "rb") as pdf_file:
    pdf_base64 = base64.standard_b64encode(pdf_file.read()).decode("utf-8")

response = client.messages.count_tokens(
    model="claude-opus-5-6",
    messages=[
        {
            "role": "user",
            "content": [
                {
                    "type": "document",
                    "source": {
                        "type": "base64",
                        "media_type": "application/pdf",
                        "data": pdf_base64,
                    },
                },
                {"type": "text", "text": "List every product in this catalog."},
            ],
        }
    ],
)

print(response.json())
```

The description can state three properties. The returned `input_tokens` value is an estimate. The endpoint is eligible for HIPAA readiness. It is also eligible for zero data retention, a separate status under which restrictions apply to Covered Models.